In the request dashboard of a snowplow-dispatch app, each outbound Claude API path gets a short annotation. The developer recently wired Claude to route-planning tools on the depot's private network and wants to pin that feature's data handling note to the right path.

The path is `/v1/tunnels`. The feature is MCP tunnels on Claude Platform, a research preview that connects a workspace to private Model Context Protocol (MCP) servers, and `/v1/tunnels` is the endpoint to which its data handling status applies. That status has two parts, and both are negative: not eligible for zero data retention (ZDR) and not eligible for HIPAA. An accurate annotation would read "`/v1/tunnels`: MCP tunnels, research preview, ZDR not eligible, HIPAA not eligible." Details of the data-flow boundary and of Cloudflare's role as subprocessor appear under Security model on the MCP tunnels on Claude Platform page.